# Review comments on a proposed hill-climb winner

A developer improving a Claude-powered agent through eval hill-climbing (`/claude-api hillclimb`) submitted this round note. The grader is a model-as-judge, an LLM that scores outputs.

```text
v4: reworded the tool instructions.
Train score way up, test unchanged.
Scratch script shows v4 gives shorter answers, so picking v4.
```

**On train versus test.** Train is the set of cases the analyzer read when proposing the edit. A gain there with nothing on test means the edit overfit to those cases. Revert it and approach the problem from another direction next round.

**On the size of the jump.** A rewording is unlikely to explain a gain this large. An LLM judge that is being gamed produces the same numbers as a real advance, so please inspect a few outputs by hand for a surface pattern the judge may be rewarding. Note the concern as a one-line `suspicious` string in v4's `summary.json`; it stays with the variant, and the full report viewer shows a warning badge.

**On the tool.** The edit was meant to change tool use, and the note has no figure for it. The wiring probe run before the loop proved only that the tool can work. Add a column, apart from the score, for how often the agent called it in this round.

**On the scratch metric.** Answer length is deciding the pick while existing only in a throwaway script. Move it into the runner's grader so all rows have it, declare it under `metrics` in `_state.json`, re-grade the earlier variants in place, and rebuild the report and status table. A recommendation can follow after that.